**I do a lot of integration work and spend most of my day in Claude Code. What does Fibtec's ETL Integrator plugin actually produce, and how does it do the work?**

According to its listing in the Claude plugin marketplace, Fibtec's ETL Integrator generates three kinds of output from Claude Code: ETL scripts, connectors for REST and GraphQL, and webhook handlers. The mechanism is a command-line client named etlgen, which the plugin drives. You work from inside Claude Code, and the plugin operates etlgen to generate the scripts, connectors or handlers. Fibtec Limited is the company that makes the plugin.